Keeping users out of systems and data they shouldn't reach is the goal that Vercel's Claude Marketplace listing sets for one of its governance tools. The method is to mint short-lived, scoped tokens for the app and tie them back to the permissions that the user holds. Vercel Connect is the name of the tool that issues those tokens.